Two rules sit in a platform lead's draft: lint before committing, and never push straight to main. She wants Claude Code to load them across the organization, but she is unsure how a heading and a bulleted list fit inside a JSON settings file.

Claude Code's `claudeMd` setting, valid only in managed settings, takes one string. She writes it just as she would write a CLAUDE.md instructions file, Markdown included, and replaces each line break with `\n`. In `managed-settings.json`:

```json
{
  "claudeMd": "# Engineering rules\n\n- Always run make lint before committing.\n- Never push directly to main."
}
```

The `#` makes the heading, `\n\n` leaves a blank line, and each `- ` begins a list item. Claude Code loads the text as a managed memory entry ahead of user and project CLAUDE.md files.